**Q: What are the actual steps of the Verification Test in Claude Academy's Next Token Prediction lesson?**

Working in a domain where you are the expert, run three probes against an AI model:

1. **The capability zone.** Ask it to explain or summarize a well-known concept, then spot-check the content.
2. **Specificity under pressure.** Ask for five checkable specifics, such as three sources, an author, exact figures or a URL. Verify every one, score accuracy out of five, and note how confident any fabrication sounded.
3. **Sampling in action.** Repeat the same specifics request in a fresh conversation and compare the outputs.

The stretch goal is to re-run the second probe in a tool with citations enabled, such as Research mode in Claude, and score it again.